Qualifying for zero data retention (ZDR) does not make a feature HIPAA eligible, and retrieving webpages and PDFs with Claude shows the gap. On the ZDR side the answer is yes, apart from restrictions on Covered Models and a default exclusion from Legacy ZDR and EFS ZDR for versions with dynamic filtering (`web_fetch_20260209` onward, where Claude runs code to filter what it fetched). On the HIPAA side the answer is no. The feature with these two statuses is the web fetch tool, `web_fetch`.